**Spotting where a Server Card disagrees with the running server**

A published card can give one version or title while the connected MCP server reports another. When that happens, the value from the live connection counts, because a Server Card (the static JSON description of a remote server) is only advisory. The MCP Inspector web client, since version 2.21.0, gathers all such mismatches into a table for Streamable HTTP and SSE connections, then follows it with the card's source, name, title, version, description, remotes and extensions info. That differences table is the opening item of the **Server Card** section in **Connection Info**.